A duplicate hostname, a bare suffix such as `com` or an IP address in a web tool's domain filter stops a Claude Managed Agents request. Agent create, agent update, and any session create or update carrying `tools` can each be refused for this reason. To locate the problem, read the start of the message: in `allowed_domains.0: IP addresses are not supported...`, the word before the dot is the list and the number is the zero-based index. The refusal, for `allowed_domains` and `blocked_domains` alike, arrives as HTTP 400 with `invalid_request_error`.